**Q: I've set up plenty of integrations, and I assume I'll need to file a firewall ticket to open inbound ports before Claude can reach our private MCP server through an MCP tunnel. Which inbound rules should I ask for?**

None. An MCP tunnel, the feature that gives Claude a path to a Model Context Protocol (MCP) server inside your private network, doesn't depend on connections arriving from outside. The tunnel's connections start inside your network, so your firewall doesn't need inbound rules for it.

What you do need first is access to the feature. For Claude Enterprise, where MCP tunnels are available, ask your Anthropic account team. For Claude Platform, where they are in research preview, request access to the preview.